**The schema argument that isn't there**

*Question:* The function is called `NewBetaToolFromJSONSchema`, so I have a JSON Schema string ready to go. Which position does it belong in?

*Answer:* None, despite the name. In the Anthropic Go SDK's beta tool runner, `toolrunner.NewBetaToolFromJSONSchema` accepts exactly three arguments: the tool's name, its description and a handler function. The schema is generated for you from the struct tags on the handler's input type.

```go
type GetWeatherInput struct {
    City string `json:"city" jsonschema:"required,description=The city name"`
}

weatherTool, err := toolrunner.NewBetaToolFromJSONSchema(
    "get_weather",                    // name
    "Get current weather for a city", // description
    getWeather,                       // handler
)
```

In this example `getWeather` is a function that takes a `context.Context` and a `GetWeatherInput`, so the tags on `GetWeatherInput` supply the schema. Check `err` before using the tool.